A product manager at a tutoring company has two Zoom features on her roadmap. In one, each tutor schedules and edits their own lessons. In the other, the operations head views a dashboard of everyone's meetings. She wonders whether both need the same kind of permission.

The scopes reference in the partner-built Zoom plugin for Claude (anthropics/knowledge-work-plugins) recommends a different OAuth type for each, along with a different scope, which is the permission requested during authorization.

For a user managing their own meetings, it recommends User OAuth with a scope such as `meeting:write`, which creates, updates and deletes meetings and reaches only that user's data. For an admin dashboard covering all users, it recommends Admin OAuth with a scope such as `meeting:read:admin`, which views meeting details for all users in the account.